**Q: How does claude-for-legal's /demand-draft decide how hard to threaten?**

The skill in Anthropic's litigation-legal plugin matches consequence language to the letter's tone posture, which has three settings:

- `relationship-preserving`: "We hope to resolve this without further action."
- `measured`: "If not cured within [N] days, we will consider our options, including litigation."
- `scorched-earth`: "Failure to cure within [N] days will result in immediate legal action, including [specific relief]."

Where tone could shift, the draft also includes a compact alternative phrasing inline, in this format:

> *The attached invoice of $X remains unpaid.* [or more assertive: *You have failed to pay the attached invoice of $X, due [date].*]